**`content` on a refused Claude API response**

`content` is the array that carries the output of a Claude API response. When the model declines a request before producing any output, that array is empty. Nothing is raised, since a refusal arrives with HTTP status 200. The relevant fields of such a response look like this:

```json
{
  "stop_reason": "refusal",
  "content": []
}
```

Code that reads `content` first finds nothing there and has no explanation for it, so test `stop_reason` for `refusal` before touching the array.